**Which authorize parameters can live in config, and which change per login?**

*I'm splitting my Sign in with Claude URL builder into constants and runtime values. Help me sort them.*

The query string for `https://auth.claude.com/oauth/authorize` has eight parameters in three groups:

- **Fixed:** `response_type=code` and `code_challenge_method=S256`.
- **Your app's:** `client_id`, `redirect_uri`, and `scope` (for example, `openid email`).
- **New for each sign-in:** `state`, `nonce`, and `code_challenge`.

The first two groups suit constants. The third comes from random values created on every click. `code_challenge` is the `S256` hash of the PKCE (Proof Key for Code Exchange) code verifier, and the verifier itself must stay out of the URL: store it with the browser session and send it later with the code. Because the service is in beta, these parameters can change.